The Claude API reference holds three kinds of endpoint-level detail that users of the `ant` command-line tool need: the parameters specific to an endpoint, the fields of its request, and the schema of its response. General CLI mechanics, such as output formats, `--transform` and the ways to pass a request body, apply across all endpoints. What goes into a particular call such as `ant messages create`, and what comes back from it, is specific to that endpoint and is documented in the API reference.